`qodo-pr-resolver` is a core skill in the Qodo Skills plugin, which links Claude Code to the Qodo platform. It pulls Qodo review comments from open pull requests (PRs) and lets the user fix the issues in either of two ways: interactively or in batch mode. The skill also provides automatic commits and PR summary comments.